**Q: Deid shows a "Verified" label in the Claude plugin marketplace. That means Anthropic built it, right?**

No. The maker of the Deid plugin is roselabs. "Verified" is the plugin's developer tier, and Verified plugins are those that come from developers whose identity Anthropic has verified. The label therefore describes the developer: Anthropic has confirmed who is behind the plugin, and the listing credits roselabs as its maker. Deid itself is the plugin that gives Claude a document's text with names and other personal information replaced by placeholders, and it requires the Deid application on a Mac.